For a construction bidding tool, a developer wrote two scripts: one pulls the words out of each tender PDF, and another takes a screenshot of every page. Both outputs are then stitched into a prompt by hand.

PDF support in the Claude Messages API already performs both jobs. When a PDF arrives in a `document` content block, the system turns each page into an image, extracts that page's text, and supplies the text alongside the matching image. The model therefore receives the tender as a combination of text and images. All active Claude models, `claude-opus-5-6` among them, support PDF processing. The developer can send the original file in a `document` block, by URL, base64 data or Files API `file_id` as the platform allows, and follow it with a `text` block holding the question. The file must be a standard PDF without a password or encryption.